An eval run that a projection could have avoided was paid for in one frontier-hard Claude migration: the mid tier at high effort turned out to be priced above the configuration already passing. Its medium-effort neighbor had been cheaper than that passing configuration but scored far below the required minimum. A search that skips cells projected above the incumbent's cost would stop after the medium failure and leave the high cell unrun, which is how the model × effort walk prunes.